"How we Claude Code" is a session in Anthropic's Code with Claude event program. According to its listing, the session shows how Anthropic engineers actually use Claude Code day to day. The subject is the company's own working practice with the tool, and the hands-on part has attendees set up a real code repository in the manner that Anthropic uses internally.